A property manager named Grant receives documents from dozens of tenants and contractors through various apps. He plans to connect every one of them so that Claude can fetch and summarize whatever comes in.

File transfers with connectors, in beta, can do the fetching: Claude saves a file from a connected app into the chat and opens it there, provided the app is in the connectors directory and its developer has added file support. The feature comes with a warning that bears on Grant's plan. A file from an app can contain text written to mislead Claude.

The guidance is to connect only apps you trust. Before adding each app, Grant should decide whether he trusts it and leave the others unconnected. Saving follows the permission he sets for each connector tool, so he should set those permissions deliberately for the apps he does connect.